**Claude Code Remote repository tools that survive a block**

The repository tools of the `claude-code-remote` MCP server, which can include `add_repo`, `check_repo_access`, `list_repos` and `register_repo_root`, still load in new Claude Code self-hosted sessions (public beta, Team and Enterprise plans) when the server is blocked by a `managed-mcp.json` file, the `disableSideloadFlags` setting or an `allowedMcpServers` list. Deny rules remove them, on Claude Code v2.1.301 or later:

```json
{
  "permissions": {
    "deny": [
      "mcp__Claude_Code_Remote",
      "mcp__claude-code-remote",
      "mcp__bf7c680d-5fdc-5ef4-b4a0-abadb619bf0a"
    ]
  }
}
```